**`--settings` in the Claude Code CLI**

`--settings` supplies settings for one Claude Code session, either as a path to a JSON file or as an inline JSON string.

```bash
claude --settings ./settings.json
```

A key you set this way overrides the same key in your `settings.json` files for that session. Most lists are an exception, since they merge with the lists in those files. Any key you leave out keeps the value it has in the files. When you pass a path, it must point to a regular file of at most 2 MiB.